Sometimes the thing to be found in Slack is a person or a channel and not a message. The slack-search skill, in the Slack plugin of anthropics/knowledge-work-plugins, assigns a tool to each case. To locate a person from a name, an email or a role, the tool is `slack_search_users`. To locate a channel starting from its name or from its description, the tool is `slack_search_channels`.